**Roughly 40 to 70 MB less memory per session**

Memory use falls by roughly 40 to 70 MB in each session, according to Anthropic's changelog, which states the saving as an approximate range and counts it per session. The reduction comes from a change in how code is loaded: instead of the entire bundle being kept in memory, code loads on demand. Anthropic made this change to its command-line tool, Claude Code.